Tool runner results are not restricted to strings. In this beta feature of the Anthropic SDKs, which executes tools when Claude calls them, a tool may return content blocks, namely text, image, or document blocks, and that makes multimodal results possible. One condition applies: the tool signature of the SDK in use determines whether a tool returns a string or content blocks.